Four of a startup's past supporters have taken jobs elsewhere, and the founder, Mei-Ling, who still does her own selling, has time to chase only one or two. She needs a judgment on each that she can check. The watchlist skill in the partner-built Common Room plugin (anthropics/knowledge-work-plugins) gives each moved champion a fit rating of Strong, Possible or Poor. The rating is made against two things. One is the company context, meaning what the user's company sells and who it sells to (its ICP). The other is the seniority of the person's new title. The skill also tells Claude to name the fields that decided the rating, so Mei-Ling can see whether something like `employees` or `subIndustry` tipped it. The rating appears in the Fit column of the report's "Champion moves" table.